A high school history teacher has connected Google Docs to Claude from the Claude marketplace and has been editing lesson plans by giving Claude their links. Today she remembers only the title of last year's unit on the French Revolution, not where it is. She also wants a brand-new handout started from nothing. She wonders whether her current setup can do either.

The Google Docs connection works on documents that the user links to, which is why her linked lesson plans have been available for editing. Finding a document by name and creating a new one call for a second connection: Google Drive. The Google Docs listing says to connect Google Drive as well for those two tasks. The teacher keeps Google Docs connected and adds Google Drive, and then she can ask Claude to find the unit by its title and to create the handout.